Needing `write:plugins` or `read:connectors` on an Enterprise Admin API key means involving the primary owner, because neither is a Compliance API scope. The same is true of a key for any organization other than the requester's own. Both cases come from the rule for the organization owner role in Claude Enterprise: Compliance API scopes only, on a key for that owner's organization only. No such restriction on scope selection applies to the primary owner.